**How much of the Admin API the Anthropic Terraform provider covers**

The Admin API is only partly reachable through the Anthropic Terraform provider. The provider's organization resources call it to manage these objects:

- workspaces and workspace members
- service accounts and federation rules
- encryption keys
- OpenTelemetry destinations

The remainder of the Admin API lies outside those resources. Developer API keys, invites, and usage reports are examples, and each needs a direct call to the Admin API.